**Q: I never added our operator service account to any workspace. Must I do that before a Linked billing app can have a default workspace?**

Not necessarily. The default workspace of a Linked billing app (beta on Claude Platform) is where requests made with customers' own access tokens run, and it has to meet two conditions: it isn't archived, and the operator service account is a member of it. The operator service account is the non-human account as which your back end calls the Claude API.

Every service account is a member of your organization's built-in workspace named **Default**, so that one can always be selected. Any other workspace qualifies only if it satisfies both conditions. Once a customer is linked, don't archive the workspace that you chose.